To give Claude both access to an outside system and a procedure for working with it, the connection comes first and the instructions come second. In practice, that means setting up a Model Context Protocol (MCP) server and afterward adding a skill that makes use of that server. This two-step order is the advice for combining the two in Anthropic's December 2025 article on extending Claude's capabilities with skills and MCP servers.